With an agent and an environment already created, two Python SDK steps put Claude Managed Agents (beta) to work on an outcome, an end result graded by a rubric. First a session is opened from the agent's ID and the environment's ID. Then an event holding the description, the markdown rubric (`RUBRIC` here) and an iteration cap goes to that session's ID. The event type is `user.define_outcome`.

```python
session = client.beta.sessions.create(
    agent=agent.id, environment_id=environment.id, title="Costco DCF model"
)
outcome_event = {
    "type": "user.define_outcome",
    "description": "Build a DCF model for Costco in .xlsx",
    "rubric": {"type": "text", "content": RUBRIC},
    "max_iterations": 5,
}
client.beta.sessions.events.send(session_id=session.id, events=[outcome_event])
```